# Review: permission rules for a team that uses Claude Code auto mode

A teammate proposed these rules for sessions in auto mode, the Claude Code permission mode where a classifier model reviews actions instead of the user.

```text
allow: Bash(python*)
allow: Bash(timeout *)
allow: Bash(* --version)
allow: Bash($HOME/bin/*)
allow: Monitor
allow: Bash(npm test)
ask:   Bash(git push *)
```

**The first four allow rules won't apply in auto mode.** On entering it, Claude Code drops broad allow rules that grant arbitrary code execution. These four are a wildcarded interpreter, a wrapper followed only by a wildcard, a shell rule that starts with a wildcard, and one of the wildcarded paths that get dropped. Blanket `Bash(*)` or `PowerShell(*)`, package-manager run commands, and `Agent` allow rules are treated the same way. All of them return when you leave auto mode.

**`Monitor` is dropped too**, because Claude Code runs Monitor commands through the shell. Check teammates' versions: before v2.1.236 this rule stayed in effect, so a whole-tool match approved Monitor commands with no classifier review.

**`Bash(npm test)` survives.** Narrow rules stay in effect. One caveat applies to any allowed shell command: if it carries per-command allowed domains, the classifier still reviews it, because the rule covers the command and says nothing about its hosts.

**The ask rule works as intended.** Ask rules that match on a command's content fall back to a permission prompt. If you add one for recursive deletes, expect an extra step. In the main conversation of an interactive session, the classifier can block `rm -rf` before the ask prompt appears. You then allow the delete from the prompt saying auto mode blocked it, and approve it again at the ask rule's prompt when Claude retries.